**Attaching a Compose deployment to an existing tunnel**

An operator who already made an MCP tunnel in the Claude Console usually wants the host to use that one. With programmatic access on Claude Platform, where tunnels are in research preview, the setup component creates a tunnel of its own when it is given no ID. To point it at the Console tunnel, record that tunnel's ID and export it before running setup:

```bash
export TUNNEL_ID=tnl_...
docker compose run --rm setup
```

The variable that makes the difference is `TUNNEL_ID`.